After a tidy staging run, a language-learning app goes live with its old configuration file, which still names the workspace it has used for a year. The developer had swapped in the new identifier for the trial calls only, assuming the protection now covered the whole organization.

Enterprise Frontier Safeguards (EFS), in beta on Claude Models on Google Cloud (Anthropic managed), is turned on per workspace. It applies to every request to every model in a workspace where it is on. For a request to be covered, it has to carry the ID of the workspace that was created for EFS.

This holds at both stages: the test requests sent while checking the setup use the new workspace's ID, and so does each later request that EFS should cover. The fix is to update the production configuration to that ID once the setup check is complete.